**Runbook: operating a slow custom tool**

Scope: a `rebuild_search_index` custom tool, run by our own service for an agent on Claude Managed Agents with async tools (beta; header `managed-agents-2026-04-01`). A rebuild takes a long time, and the agent's script keeps the call open until we answer.

**When the call arrives.** Write it to our record of started calls and start a timer. The time limit is ours to set for every call that our code answers.

**While it runs.** Each call has a single result, so the tool has no way to send progress through the call. If the agent should know how far the rebuild got, send a `user.message`. The primary thread is the reader, even for a call that came from a subagent.

**If an operator wants the agent's view.** Ask for a report in a message. Without asking, we may see nothing, because text that the agent writes alongside a script or a wait might have no `agent.message` event. The request improves the odds of a report while scripts are open.

**At the time limit.** Stop the rebuild, then send `user.custom_tool_result` with `is_error` set to `true`, saying that we stopped it and whether the state of the index is known. Expect that the agent might call `rebuild_search_index` again, and keep the tool safe to repeat.

**After our service restarts.** Reconnect, work out which calls still wait on us, and compare them with the record. A call found there is never started a second time. If the rebuild survived, send its result when it finishes. If the work was lost, send an error result saying that the outcome is unknown.